A developer is building a per-customer cost report for a real estate assistant. Claude looks up tools from a large catalog many times a day, and she has added a column for counting those lookups, but no response field fills it.

The assistant relies on the Claude API's tool search tool, which finds tool definitions on demand and loads them into context. It isn't metered as a separate server tool. The `usage.server_tool_use` object in the response has no tool search field, which is why her column stays empty.

Usage appears in token counts instead. When a search loads a definition, such as a mortgage calculator tool, that definition counts as input tokens like any other tool definition. She can drop the lookup column and rely on the input token figures, which include the definitions that search brought into context.